**Q: The auth server's metadata advertises endpoints I can't use from my machine, and I need one extra query parameter on the login request. Can the MCP Inspector handle that without changes to the auth server?**

Yes, through three fields in the server's catalog entry. `oauth.authorizationUrl` overrides the `authorization_endpoint` that the authorization server's metadata advertises, and `oauth.tokenUrl` overrides the advertised `token_endpoint`.

For the extra parameter, use `oauth.authorizationParams`, which adds query parameters to the authorization request. Reserved keys can't be set this way: the Inspector drops them with a warning, so look for that warning if a parameter you configured is missing from the request.